`/status` in Claude Code confirms which subscription is active. It's useful when the built-in `computer-use` MCP server, which lets Claude control apps on macOS, is missing from the CLI's `/mcp` list, because that server requires a plan that includes computer use. Pro, Max and Ultra include it, and Team and Enterprise have it in public beta.

```text
/status
```